Devon maintains a nonprofit's volunteer portal, where people join Zoom meetings embedded in the site. Some volunteers arrive on odd browsers and get stuck, so Devon wants the page to ask, before joining, whether the visitor's browser is up to the job. The portal is built on the Zoom Meeting SDK for Web in Client View, which is driven through the `ZoomMtg` object.

The browser-support reference in the Zoom plugin for Claude shows the check for this view. Call `ZoomMtg.checkSystemRequirements()` and read `browserInfo` on the result:

```javascript
// Client View
const requirements = ZoomMtg.checkSystemRequirements();
console.log('Browser compatible:', requirements.browserInfo);
```

This form belongs to Client View. An app built on Component View makes the call on its `client` object instead and reads different fields: `video`, `audio` and `screen`.